**Blank error banner after a refused Claude stream**

My app saw `stop_reason` `"refusal"` from the Messages API and displayed the explanation from `stop_details`, but the banner was empty. Bug on my side?

**Answer:** Your handler is relying on a value that isn't guaranteed. On a streaming refusal, where a safety classifier stops the response, `stop_details` arrives on the `message_delta` event, yet its `category` and `explanation` fields can each be `null`. Keep a message of your own ready, for example "This response was stopped. Try rephrasing your message.", and show it in place of the partial text. Any logic that branches on `category` needs a default path too. Detect the refusal itself from `stop_reason`, not from those two fields.